**Q: I've been writing JavaScript for years and our utilities file shows its age. What's a sound sequence for modernizing it with Claude Code?**

The Claude Code refactoring workflow has four steps: identify, recommend, apply and verify. Start by identifying legacy code:

```text
find deprecated API usage in our codebase
```

Ask for recommendations on the file in question:

```text
suggest how to refactor utils.js to use modern JavaScript features
```

Apply the changes safely by stating that behavior must stay the same:

```text
refactor utils.js to use ES2024 features while maintaining the same behavior
```

Finish by verifying the result:

```text
run tests for the refactored code
```

Replace `utils.js` and ES2024 with your own file and target, and do the refactoring in small, testable increments.